**Does closing my laptop kill the remote task?**

*I always believed that quitting the app ends whatever Claude is doing. Is that true for an SSH session in Claude Desktop?*

Not necessarily. In an SSH session, Claude Code runs on the remote machine, so the task can keep going after you close your laptop, go offline, or quit Claude Desktop.

These events do stop it:

* You archive or delete the session while Desktop is connected.
* The remote machine restarts.
* The remote machine ends your processes when your SSH connection closes, which depends on systemd-logind's `KillUserProcesses` setting on Linux and on the SSH server on Windows.

With a Claude account, a task also waits or stops when the session's sign-in expires.